**Q: Honestly puzzled: our token use in the Claude tab crept up, and Claude Desktop now seems to remember things people only said as an aside. Are those related?**

They can be. For third-party (3P) deployments, Claude Desktop v20.24353.0 (2027-01-05) changed how memory works in the Claude tab. After Claude has answered, it goes over the conversation again to save what users mentioned in passing. That second pass uses more of your organization's tokens.

If you'd rather not have memory in the Claude tab, add `mcp__memory` to `disabledBuiltinTools`. That step turns memory off there, not merely the second pass.